Managing a Claude Managed Agents environment through its life on Claude Platform on AWS takes a different IAM action at each step. Creating one with `POST /v1/environments` needs `CreateEnvironment`, and listing with `GET` on that path needs `ListEnvironments`. On `/v1/environments/{id}`, a `GET` requires `GetEnvironment`, a `POST` requires `UpdateEnvironment`, and a `DELETE` requires `DeleteEnvironment`. Archiving via `POST /v1/environments/{id}/archive` calls for `ArchiveEnvironment`. These requests, like those to the environment's work routes, are CloudTrail Data events.